Upgrading the Zoom Probe SDK is a trigger to revisit the thresholds that decide between `allow`, `warn` and `block`. Changing the browser support baseline is a second trigger. Whenever either happens, the thresholds of the readiness policy should be recalibrated, according to the probe-sdk skill of the partner-built Zoom plugin in the anthropics/knowledge-work-plugins GitHub repository.